**Q: I've shipped a few RAG systems with simple splitters. Is there a method that groups text by meaning, and what does it cost me?**

Yes, it is called semantic-based chunking, and it is the most sophisticated chunking approach for a RAG (Retrieval Augmented Generation) pipeline, including one built on the Claude API. It runs in three steps: divide the text into sentences, use natural language processing to determine how related consecutive sentences are, and build chunks from groups of related sentences. The payoff is that it produces the most relevant chunks. The costs are twofold. It is computationally expensive, and because it requires understanding the meaning of individual sentences, it is more complex to implement than size-based, structure-based or sentence-based chunking.